**Q: What does each item in the skills list look like when I load skills into a container through the Messages API? I have one skill from Anthropic and one we wrote ourselves.**

Every entry in `container.skills` on a Claude Messages API request has up to three fields. `type` says where the skill comes from: `"anthropic"` for a built-in skill, `"custom"` for a user-defined one. `skill_id` names the skill and must be between 1 and 64 characters long. `version` is optional, also 1 to 64 characters, and takes either a specific version or `"latest"` to get the most recent one. Your two skills would look like this, with your real IDs substituted:

```json
{
  "container": {
    "skills": [
      {"type": "anthropic", "skill_id": "BUILT_IN_SKILL_ID", "version": "latest"},
      {"type": "custom", "skill_id": "YOUR_SKILL_ID"}
    ]
  }
}
```